**Is Claude's auto-connect flow a proprietary Anthropic protocol, or is there a spec I can read?**

There are two specifications behind it. Auto-connect is Claude's name for Enterprise Managed Auth, the connector feature on Claude Team and Enterprise plans that connects an organization's users to an MCP server without individual OAuth consent.

The flow is defined by the MCP enterprise managed authorization extension, published at `https://modelcontextprotocol.io/extensions/auth/enterprise-managed-authorization`.

The identity assertion, which is the signed JWT that Claude presents to your authorization server in return for an access token, is based on the Identity Assertion JWT Authorization Grant (ID-JAG). That document is at `https://datatracker.ietf.org/doc/draft-ietf-oauth-identity-assertion-authz-grant/`. Read the extension for the overall flow and ID-JAG for the basis of the assertion.